An air-quality monitoring company ships firmware tooling in Rust and wants Claude to call a sensor-history function when technicians ask questions. A teammate who works in Go keeps mentioning a helper that runs tools and returns results to Claude on its own, so the Rust developer goes looking for the equivalent.

That helper is the tool runner, a beta feature of the Python, TypeScript, C#, Go, Java, PHP, and Ruby SDKs for the Claude API. It runs tools when Claude calls them, handles the request/response cycle, and manages conversation state. The Rust SDK doesn't include it. A Rust application uses the manual loop, meaning that its own code handles Claude's tool calls, sends back the tool results, and keeps track of the conversation.